A junior engineer on a payments team has been asked to get @Claude ready to help with the team's pager rotation, and he wonders whether someone more senior has to do it. The `oncall-init` skill of the claude-tag-oncall plugin is a one-time setup that anyone can run. It belongs in the team's public oncall / monitoring channel, the standing Slack channel where alerts land and the rotation talks day to day. The skill verifies which tools Claude can reach, learns how the team runs oncall, and shows him what it found so that he can confirm it. It then saves the result as the team's section of the oncall memory, the shared notes that every channel reuses, plus a short note for that channel. When the team's tools or habits change later, someone re-runs `oncall-init` to update the setup.